Nine Claude models can return up to 300k output tokens on the Message Batches API: Opus 4.6, Opus 4.7, Opus 4.8, Opus 5, Opus 5.5, Sonnet 4.6, Sonnet 5, Sonnet 5.5 and Haiku 5.5. The group leaves out Claude Opus 4.5, whose stated max output is the 64K-token limit of the synchronous Messages API. For the nine supported models, the larger batch limit requires the beta header `output-300k-2026-03-24`.